# How to set up an unattended job with the Python Agent SDK

A job that nobody watches needs limits, a backup model and a predictable result shape. All of these are fields on `ClaudeAgentOptions` in the Python Agent SDK.

1. **Cap the turns.** Set `max_turns`, an integer that defaults to `None`, to the maximum number of agentic turns.
2. **Cap the cost.** Set `max_budget_usd` to a float. The query stops when the cost estimate, which is computed on the client, reaches that many US dollars. Leave headroom, because the estimate can pass the value. The cap counts this call's spend only, so totals restored from a resumed session are not included. The default is `None`.
3. **Choose the models.** `model` accepts a Claude model alias or a full model name. `fallback_model` names what to use if the primary model fails, and it accepts a comma-separated list. Both default to `None`.
4. **Turn on betas if the job needs them.** `betas` is a `list[SdkBeta]` of beta features to enable and is empty by default.
5. **Ask for a structured response.** `output_format` (default `None`) sets the format, for example `{"type": "json_schema", "schema": {...}}`.

```python
import asyncio
import os
from claude_agent_sdk import query, ClaudeAgentOptions


async def main():
    options = ClaudeAgentOptions(
        max_turns=15,
        max_budget_usd=2.0,
        model=os.environ["PRIMARY_MODEL"],
        fallback_model=os.environ["FALLBACK_MODELS"],
        output_format={
            "type": "json_schema",
            "schema": {
                "type": "object",
                "properties": {"todo_count": {"type": "integer"}},
            },
        },
    )
    async for message in query(prompt="Count the TODO comments", options=options):
        print(message)


asyncio.run(main())
```

`PRIMARY_MODEL` and `FALLBACK_MODELS` are this script's own environment variables; the second may hold several names separated by commas.